**How do I erase everything tied to my Claude account? And can I get it back if I change my mind?**

To delete all data associated with your Claude account, delete the account itself. Deleting conversations isn't enough, because data such as projects and account information is kept until you delete it or delete the account. As for changing your mind, there is no way back: account deletion is permanent, and you won't be able to recover your account or your conversation data. This answer is about Anthropic's consumer products, such as Claude Free and Claude Pro.